Claude Fable 5.2's solve rate on Anthropic's internal repository tasks depended strongly on the output cap, the token limit on each agent turn. At `high` effort, its Messages API default, two runs at 16,384 tokens solved 19.5% and 21.1%, costing $6 USD per attempt at list prices. At 64,000 tokens it solved 77.4% for $19 USD per attempt. A 128,000-token cap gave 78.2%. The two larger caps were single runs, and 133 tasks were scored per cap.